Ramp can write, but the month-end-prep skill in Anthropic's Small Business plugin uses it read only during the close, for card spend, bill status and account balances. Approving a bill or marking it ready to sync belongs to a different skill, `ap-processor`, behind its own payment gate. The skill adds a warning: reimbursements in Ramp overlap those in Expensify and must be counted once.